An explicit dependency instruction in an Agent Skill names the package that Claude needs and shows how to use it, without assuming that it is already installed. "Use the pdf library to process the file" is the pattern to avoid. A better `SKILL.md` passage says "Install required package: `pip install pypdf`" and then gives the Python code:

```python
from pypdf import PdfReader
reader = PdfReader("file.pdf")
```

Required packages should be listed in the Skill's instructions and verified as available. Verification matters because platforms differ: claude.ai can install packages from npm and PyPI, while the Claude API has no network access and no runtime package installation.